**Q: Beyond devices and patching, what does the Automox plugin give Claude for audit logs, data exports, webhooks and API keys?**

The official Automox MCP server, a Claude Desktop Extension in the Claude marketplace, lists tools for each of those. Auditing has `audit_events_ocsf` and `audit_trail_user_activity`. On the data and integration side, the tools are `create_data_extract` and `create_webhook`. Key management includes `create_global_api_key`, `delete_global_api_key` and `create_user_api_key`. There are also two deletion tools for action sets, `delete_action_set` and its bulk counterpart `delete_action_sets_bulk`. All nine belong to the 133 MCP tools that the server exposes across 18 domains, which include audit, webhooks and reports.